A restaurant booking bot passes function arguments directly into its reservation system. The developer marked the function `strict` in his OpenAI SDK code and removed his own validation. Now he is testing the bot with Claude and assumes the same guarantee holds.

It does not hold in the OpenAI SDK compatibility layer, which lets OpenAI clients call the Claude API. For `tools[n].function`, the layer fully supports `name`, `description` and `parameters`, but ignores `strict`. The tool use JSON is therefore not guaranteed to match the supplied schema. The same support applies to the older `functions[n]` field, which OpenAI has deprecated in favor of `tools`.

For strict schema validation of booking arguments, the fit is structured outputs on the native Claude API. While the bot stays on the compatibility layer for testing, it should check the arguments itself.